**The cold-against-cached timing**

The cold-against-cached timing decides whether caching stays on in a measured latency search of a Claude API workload. One representative request shape is timed without the cache and with it, and the timing is repeated. This happens ahead of the sweep over model, effort and thinking. Caching that is kept becomes part of the baseline, the setup every candidate is compared with. It is not excused from the eval: if this search was what turned caching on, the first pass also carries one baseline with caching off.